`model_request_start_id` and `is_error` are two fields of the `span.model_request_end` event in Claude Managed Agents. The first holds an event ID, and the second is a boolean flag. They appear next to the event's own `id`, its `processed_at` timestamp and its `model_usage` token counts:

```json
{
  "type": "span.model_request_end",
  "id": "sevt_456",
  "is_error": false,
  "model_request_start_id": "sevt_123",
  "model_usage": {
    "cache_creation_input_tokens": 0,
    "cache_read_input_tokens": 6656,
    "input_tokens": 3571,
    "output_tokens": 727
  },
  "processed_at": "2026-04-07T04:11:32.189Z"
}
```